Two bugs trouble Oksana's error tracker for an invoice-processing agent. Some background-job failures are counted twice, and others crash her parser because the job identifier is empty.

Both follow from how Claude Managed Agents (beta) reports problems with workflow runs, the background work that a session's agent starts. The `workflow_run.error` event is emitted in two cases: a run met an error, or an error kept a run from being created. In the second case `workflow_run_id` is `null`, so her parser has to accept a null value.

The double count has a separate cause. A run that ends with a `result.type` of `error` emits `workflow_run.error` first and then `workflow_run.status_ended`, and both carry the same `error`. Oksana can match the two by `workflow_run_id` when she reads them from `GET /v1/sessions/{session_id}/events` and record that failure once.